**Q: When Zoom Meeting SDK init fails in my React Native app, I figure I can just loop and retry with the same token until it works. Fine?**

That goes against the guidance in the Zoom plugin for Claude, a partner-built plugin in the anthropics/knowledge-work-plugins repository. Its React Native Meeting SDK lifecycle says: "If initialization/auth fails, stop and rotate token before retrying." The advice covers both initialization failures and authentication failures, and it sets an order: halt first, replace the token, and only then try again. In that same lifecycle, initialization is the `initSDK` call, which takes `jwtToken`, `domain` and logging options, and the app checks `isInitialized()` before it moves on to meeting actions.